The `model` field of an agent in a List Agents response on Amazon Bedrock is an object that says which model the agent uses. On this beta Claude Managed Agents endpoint, `GET /anthropic/v1/agents`, the object holds a single key, the model's `id`, because a list returns nothing else about the model. A typical value looks like this:

```json
"model": {
  "id": "us.anthropic.claude-sonnet-5-5"
}
```